A shell loop or custom supervisor that restarts a Claude Code self-hosted runner should use a wait that grows. Start with five seconds. After each run that ended within a minute, double the wait for the next restart, up to five minutes. After a run that lasted a minute or more, go back to five seconds. Runners execute Claude Code cloud sessions inside your network, in self-hosted environments that are in public beta on Team and Enterprise plans.